The olympiad-specific moves in `solver_heuristics.md`, a reference file of Anthropic's math-olympiad plugin, include five techniques. Find the invariant: when a game, transformation or iteration is involved, look for a preserved quantity such as parity, a sum or a product modulo something. Find the extremal: take the largest, smallest or leftmost object. Double count incidences, edges or sums over pairs. Use a 2-coloring so the claim becomes a parity statement. For inequalities, apply smoothing/adjusting, moving two variables closer together or further apart.